**The `chat(messages, tools)` helper in the Ruby MCP client**

`chat` wraps the Claude API call in the Ruby client of the Model Context Protocol (MCP) "Build an MCP client" tutorial. It passes the model, the token cap, the message history and the tool definitions to `messages.create` in the Anthropic Ruby SDK. Because `tools` goes out with each call, Claude can continue requesting tools turn after turn. `ANTHROPIC_MODEL` is `"claude-haiku-5-5"` and `MAX_TOKENS` is 10000.

```ruby
def chat(messages, tools)
  anthropic_client.messages.create(
    model: ANTHROPIC_MODEL,
    max_tokens: MAX_TOKENS,
    messages: messages,
    tools: tools
  )
end
```